**Is there any training material from Anthropic aimed at nonprofits specifically?**

Yes. Claude Academy has a collection called "Claude for nonprofits," built around the idea of making a small team go further. It brings together courses, guides and workflows for two audiences: nonprofit staff who use Claude in their daily work, and the admins who set it up. The topics range across grant research, donor outreach, impact reports and volunteer programs, along with setting up Claude for your organization. If you want one place to send both your development staff and whoever handles your tools, this collection covers both groups.